A 403 from the stream, chat or interrupt route of the road trip planner quickstart, a Claude Managed Agents demo in anthropics/claude-quickstarts, is what a caller gets for a session ID that the app does not accept as its own. Presenting such an ID to `/api/session` yields a fresh trip, so another person's events are not handed back. Behind both outcomes is `ownedSession()` in `src/lib/client.ts`, and the project's README tells anyone forking the app to route every client-supplied session ID through it.